**Decision Guide: Choosing a Skill in Facebook Posts Skills - Automations.app**

This guide matches common tasks to four skills in Facebook Posts Skills - Automations.app, a Claude marketplace plugin for organic Facebook Page posts. The descriptions follow the plugin's listing.

**First, check the scope.** Each of the four skills below is for organic Page posts only. If the task concerns Ads or Reels, or if it is the act of publishing, none of them applies.

**When the question is what to post and when,** choose `facebook-post-content-calendar`. It plans a realistic organic Facebook Page calendar, and the plan includes themes, timing hypotheses, owners and dependencies.

**When the words of a post still need writing,** choose `facebook-post-copy-variants`. This skill produces native captions for organic Page posts, built on a clear hook, specific proof and a call to action that is truthful.

**When comments need sorting and answering,** choose `facebook-post-community-response-triage`. Two conditions define its input: the comments are supplied to it, and they sit on organic Page posts that are owned. It triages those comments and drafts replies that respect privacy and are reviewed by a human.

**When the question is which formats or themes did better,** choose `facebook-post-format-performance-review`. It compares organic Page post formats and themes fairly, and the listing names two means of doing so: matched observation age and explicitly scoped outcomes.

The calendar and caption skills address posts that are still being prepared, while the triage and review skills address comments and results on posts that already exist.